**Q: Our identity provider logs a 409 when it tries to deactivate a user in Claude for Government over SCIM. What's going on?**

That person most likely has an existing, active account that isn't linked to their SCIM directory entry yet. In that state, Claude for Government refuses the directory's request to deactivate the user, delete them, or change their email address, and it returns a 409 error.

Have your directory resend the request after the account is linked. Linking matches on email address and happens when a provisioning rule names the person's organization, or at the latest at their next sign-in once they are in an organization. If the person has left the agency, have an Owner deactivate the account first, then resend.